**I finally deployed my first MCP server and it has a real public address now. How can I try it myself in Claude?**

Add the server by its URL to your own Claude account as a custom connector. An MCP server gives Claude tools to call, and a connector is how it appears to someone using Claude. The URL should be public HTTPS, since claude.ai, the Claude desktop and mobile apps, and Cowork connect to URL-added connectors from Anthropic's infrastructure. With the custom connector in place you can check the connection, look at the tool list, and make a real call from a chat. Submitting the server for review is the step that lets other people find it in the directory.